**Q: Does the Claude Academy API course teach MCP, and is it just tools or the client side as well?**

The Claude Academy course "Building with the Claude API" has a full module on MCP, the Model Context Protocol, and it covers more than tools. After "Introducing MCP", there are lessons on MCP clients and project setup, then on defining tools with MCP and on the server inspector. The client side gets its own lesson, "Implementing a client". The module also treats resources (defining them and accessing them) and prompts (defining them and using them in the client). It finishes with "Quiz on Model Context Protocol".